Bonsai, a business tool for freelancers and consultants, can be connected to Claude through its marketplace plugin. Once it is connected, the user runs client work by asking in ordinary language, across the span from the first lead to the final invoice. Example requests include "Add a $12,000 deal for Acme." and "Invoice Acme for 10 hours at $150." Bonsai's listing sums up the benefit it claims as "Less admin, more time for paid work."